Omar runs infrastructure for a publishing company. Scanners keep flagging problems that his deployment setup already blocks, because those protections don't appear anywhere in the application code. He wants somewhere to write them down so that the tool takes them into account.

In Claude Security, Anthropic's product for finding vulnerabilities, each project has a knowledge base for this purpose. A team can describe how its code is deployed, which security policies apply, and anything a new security engineer on the team would need to know. Anthropic notes that every environment has controls a scanner can't see from the code alone, and the added context helps Claude Security skip risks the environment already handles. The knowledge base arrived with the October 21, 2026 release, in public beta for Claude Enterprise customers.